**`--health-host`, `/readyz` and other self-hosted runner additions**

`--health-host 127.0.0.1` was added as an option to the Claude Code self-hosted runner in version 2.1.341 (December 9, 2026). The same release gave the orchestrator a `/readyz` page and added metrics in two areas: refused model requests, and how sessions are released. It also added startup warnings for hooks that can't run and for host config that can't be read.